Marta runs internal tooling at a logistics company. Her Rust service already sends messages to Claude, and now her manager wants it to handle housekeeping too: inviting staff, listing members, setting up team spaces and machine identities. She looks at the top level of the client and cannot tell where to start.

The Anthropic Rust SDK keeps organization administration in its beta namespace, `client.beta().organization()`. Under it sit the methods for invites, users, workspaces, service accounts, external storage, federation rule workspaces and Google project data controls, and they call endpoints under `/v1/organizations/`. Each method accepts a single typed params struct, and awaiting the call gives the return type defined for that method.

```rust
// params: UserListParams
// GET /v1/organizations/users, returns Page<BetaOrganizationUser>
client.beta().organization().users().list(params).await
```

Marta can switch `users()` to `invites()` or `workspaces()` and follow the same pattern with that method's params struct.